**Will a batch just ignore `fallbacks`?**

*I figured a Claude API batch would silently skip a field it can't use, so I haven't bothered stripping `fallbacks` from my payloads.*

Strip it. The field isn't ignored: a single request that sets `fallbacks` causes the entire batch to be rejected with a 400 `invalid_request_error` in this form:

```text
requests[{index}] (custom_id='{custom_id}'): The `fallbacks` parameter is not supported for batch requests.
```

`fallbacks` belongs to server-side fallback, the beta feature in which the API retries a refused request on another model, and batch requests can't use that feature. Remove the field from every payload before you submit. To deal with refusals in a batch, retry the requests that were refused.